Devon coaches adults privately and is preparing for a lesson on Thursday. He has no full game to review this time. What he has is nine separate chess positions he collected from his students' play, and he wonders whether a game-review tool is any use for that. The Chess Analysis plugin for Claude, from the Claude marketplace, covers more than complete games. Its listing states that "Up to twelve positions or puzzles in one PDF work too." His nine positions fall under that limit of twelve for one PDF. Full finished games remain the plugin's main case, where Claude has the Stockfish engine check every move, but sets of positions or puzzles are handled as well.